Marcus, a DevOps engineer at a fintech startup, has just saved a proxy rule that limits the office network to the company's Claude organization. Developers arrive in an hour, and he wants to check the rule before they do.

The rule implements Tenant Restrictions, available to Enterprise plans and Console organizations. The way to test it is to send a request from the restricted network using the organization's own API key:

```
curl https://api.anthropic.com/v1/messages \
-H "x-api-key: $CLAUDE_API_KEY" \
-H "anthropic-version: 2023-06-01" \
-H "content-type: application/json" \
-d '{"model":"claude-sonnet-4-6","max_tokens":1024,"messages":[{"role":"user","content":"Hello"}]}'
```

The command contains no `anthropic-allowed-org-ids` header, because injecting it is the proxy's job. A 403 with the code `tenant_restriction_violation` means the key's organization isn't on the allowlist. A 400 mentioning multiple or malformed `anthropic-allowed-org-ids` headers means the proxy is sending them incorrectly.